**What credential do I need to create workspaces and service accounts with the Anthropic Terraform provider?**

Those are organization resources, and on the Claude API they need an organization-level credential. The category includes types such as `anthropic_workspace`, `anthropic_service_account` and `anthropic_federation_rule`. At a terminal, you can get such a credential from the `ant` CLI with the `org:admin` scope:

```bash
ant auth login --profile admin --scope org:admin --base-url https://api.anthropic.com
```

This login works only for an organization admin. It also makes `admin` the active profile, so run `ant profile list` first and note which profile is marked `*`. The provider, `anthropics/anthropic`, is in beta.